Olu manages a forty-person customer support department and is asked what monthly Claude limit his group needs. He estimates one agent's usage, multiplies by forty, and plans to hand the administrator the total, picturing a shared pot that the team draws down together.

A group cap in Claude Enterprise doesn't work as a pot. It is a per-member limit that every member of the group inherits. It is not a pooled budget, and it is not necessarily proportional to headcount. The question it answers is "how much does one member of this group typically need?"

Olu should therefore give the administrator the figure for one typical agent. The group cap is the scale mechanism for spend: size it to the group's typical usage and let membership do the assignment. That replaces setting caps one member at a time, since an agent in the group inherits the number.